A 400 error on a later turn of an MCP connector (beta) conversation can come from switching beta headers. If the history sent to the Messages API includes an `mcp_tool_result` block with an image from a Model Context Protocol (MCP) tool, a different header such as `mcp-client-2026-09-15` or `mcp-client-2025-11-20` causes the rejection. The working pattern is to pass the earlier assistant message back exactly as received and keep using `mcp-client-2026-11-21`.